In Anthropic's claude-for-legal `litigation-legal` plugin, the `/claim-chart` skill states that it decides neither claim construction in patent matters nor the controlling elements in civil matters. What it does in their place is flag the disputed terms (patent) or the baseline elements (civil) and build the chart under assumptions that it states.